Anthropic's tool use tutorial is a course kept in the `tool_use` folder of the anthropics/courses repository on GitHub. It runs across six lessons. Anthropic describes the tutorial as comprehensive and says that it teaches everything a learner needs to know to implement tool use successfully in workflows with Claude. The repository holds five educational courses, and tool use comes fifth in the order Anthropic suggests for completing them.